Freelance developer Ingrid has a script that Claude Code runs before each tool call, and it writes notes to a local file. She also exports telemetry to a dashboard. Lining the two records up by clock time fails when several calls land in the same second.

Her script is a Claude Code hook, and hooks share an identifier with the telemetry. The OpenTelemetry (OTel) event `claude_code.tool_decision`, logged when a tool permission decision is made, has a `tool_use_id` attribute that uniquely identifies the tool invocation. It matches the `tool_use_id` that Claude Code passes to hooks.

Ingrid changes her hook to save the `tool_use_id` it receives with every note. She can then join her file to the OTel events on that value and see, for each call she recorded, whether `decision` was `"accept"` or `"reject"`.